For working with suggestions, one plugin on the Claude marketplace offers a tool named for each of four actions: searching (`search_suggestions`), fetching a diff (`get_suggestion_diff`), updating (`update_suggestion`) and closing (`close_suggestion`). A fifth tool, `request_changes`, is listed with the plugin as well. All five belong to Promptless, which connects to Claude for searching, reading and editing documentation.